**Q: How do I turn a plugin on centrally so Claude can read its files in local Claude Desktop Code sessions? We have `allowManagedHooksOnly` on, so I figure its hooks won't fire.**

Its hooks will run, so review the plugin first.

Open the Claude Code managed-settings file, profile, or `HKLM` registry policy that sets `disableSideloadFlags`. Under `enabledPlugins`, add the plugin in this form and set it to `true`:

```
plugin-name@marketplace-name
```

The marketplace's name is the `name` value in its `marketplace.json` file.

Claude Code then installs the plugin and keeps it on for everyone who receives those settings. The plugin's hooks run for all of those users, even where `allowManagedHooksOnly` is `true`. If the settings don't register the marketplace yet, also add it under `extraKnownMarketplaces`.